**How to turn a pandas DataFrame into an Excel workbook with Claude's `xlsx` skill**

These steps follow the Python portfolio example in the Claude Cookbook's financial Skills notebook (Anthropic SDK 2.0.0 or later, model set to `claude-sonnet-5-5`). Here `portfolio_df` is a DataFrame of holdings and `sector_allocation` is a dictionary of sector weights.

1. Name every sheet in the prompt and split it into labeled sections. The full example has sections for holdings, portfolio summary, sector allocation, key risk metrics and rebalancing recommendations.
2. Place the data under its section label with f-string interpolation. Tables go in through `.to_string()`, and dictionaries through `json.dumps(..., indent=2)`.
3. Ask for colors and charts in ordinary sentences.
4. Finish with a general formatting request.

```python
prompt = f"""
Create a portfolio analysis Excel workbook with 2 sheets:
Sheet 1 - "Portfolio Overview":
Section 1 - Holdings (top of sheet):
{portfolio_df[["ticker", "name", "shares", "market_value", "unrealized_gain"]].head(10).to_string()}
Apply conditional formatting: green for gains, red for losses.
Add a bar chart showing top 5 holdings by value.
Sheet 2 - "Sector Analysis & Risk":
Section 1 - Sector Allocation:
{json.dumps(sector_allocation, indent=2)}
Include a pie chart of sector allocation.
Apply professional formatting with clear sections and headers.
"""

response, results = create_skills_message(
    client,
    prompt,
    [{"type": "anthropic", "skill_id": "xlsx", "version": "latest"}],
    prefix="portfolio_analysis_",
)
```

The list in the third argument picks Anthropic's Excel skill; the PowerPoint skill uses an identical list with `pptx` as the `skill_id`. `create_skills_message` is a helper defined in the notebook, not an SDK method. It hands back two values, the API response and the outcome of downloading the generated files, and it forwards `prefix` to the notebook's `download_all_files` utility.